**Picking up agent work after the spend cap is hit**

An agent that runs out of budget halfway through a task does not need a new session. Claude Managed Agents (beta) pauses the session instead of ending it, keeping the history and the sandbox as it would for any idle session. Changing the cap, or removing it altogether, restarts the work that was paused by the budget. A client recognizes this state by an idle session whose `stop_reason` is `budget_reached`.